A Google Cloud project link ties one project to an Anthropic organization by proving that the organization administers it. As one of the three kinds of linked cloud account, it covers two platforms within the project. The first is Claude Models on Google Cloud (Anthropic managed), and the second is Claude Models on Google Cloud (Google managed). Anthropic programs that the organization is already approved for can apply once the project is linked, provided that the platform offers them.